**A key that can change Claude Tag resources but can't list them**

Creating a Bundle works and the reply contains that Bundle, yet the same key has no access to any `GET` endpoint. That combination is expected in the Claude Tag API (beta, for Claude Enterprise organizations only). Responses to changes hold the changed resource even when the caller has no read permission, but write permission never implies read permission. The pattern describes an Enterprise Admin API key whose sole scope is `write:claude_tag`. Reading requires a key that has `read:claude_tag`.